A content director worries that if five writers start drafting with an AI assistant, the company will end up sounding like five different brands. She wants faster drafts that still read as one voice.

Anthropic's Marketing team handled this by building custom instructions for Claude that encode Anthropic's voice and style guidelines. The purpose, Anthropic says, is to make sure all Claude-generated content aligns with brand standards. Content creators at Anthropic draft blog posts, social media campaigns and product announcements with Claude's assistance. According to Anthropic, they finish in hours what previously took days of iteration, which lets the team speed up content development across channels while keeping the brand consistent.